Manual review, meaning a developer reading Claude API outputs personally, counts as a check in cost optimization but only for one kind of lever. It can gate free wins, the changes such as prompt caching and batch processing that reduce spend without reducing output quality. It never clears a tradeoff, the changes such as effort or model choice that exchange cost for intelligence. Where hand review is a project's only check, `/claude-api cost-optimize` keeps each tradeoff marked as needing an eval.